**Catching internal figures before an RFQ is handed over**

Several kinds of content cause a supplier-facing RFQ block to be rejected: purchase-order history figures (unit prices, PO numbers, totals), another supplier's name, a target price, and rate values that originate in an `MFG_*` variable or the plant profile. To look for them, the block marked SENDABLE is read in isolation from the rest of the reply. This step is the outbound document check, which Claude for Manufacturing's supplier-quote-request skill applies to the package it drafts.